**Reference: the 24 tools of the Process Street integration for Claude**

The Process Street integration on the Claude marketplace lists 24 tools, which are the named operations that it offers. Between them they cover workflows, workflow runs, tasks, data sets, form fields, approvals and users. Sorted by subject, the names fall into five groups.

*Workflows and workflow runs (7 tools).* This is the largest group. One name, `listWorkflows`, concerns workflows themselves. The remaining six concern runs: `listWorkflowRuns`, `getWorkflowRun`, `createWorkflowRun`, `deleteWorkflowRun`, `assignWorkflowRun` and `listWorkflowRunAssignees`.

*Tasks (6 tools).* The task group consists of `listTasks`, `getTask`, `assignTask`, `listTaskAssignees`, `listTasksByWorkflowRun` and `listWorkflowTasksByWorkflow`. The last two names differ in their endings, one referring to a workflow run and the other to a workflow.

*Data sets (5 tools).* Here `listDataSets` refers to data sets as a whole, while `listDataSetRecords`, `getDataSetRecord`, `createDataSetRecord` and `deleteDataSetRecord` refer to records.

*Form fields (4 tools).* All four names begin with "list": `listFormFields`, `listFormFieldOptions`, `listFormFieldValues` and `listFormFieldValuesByTask`.

*Approvals and users (2 tools).* Each of these subjects has a single tool, `listApprovals` for approvals and `listUsers` for users.

Adding the groups gives 7 + 6 + 5 + 4 + 2 = 24, which accounts for every tool in the Process Street listing.